The `k12-check-for-understanding` skill in anthropics/k12-teacher-skills treats stems (question text) and answer choices as student-facing. Claude is told to include no annotation, symbol, label, bolding or formatting that identifies the key (the correct answer), references an error pattern or names a next step. The skill's reason is that drafting them clean once makes the handout safe to hand over unedited.